Every time the team's API style guide changes, Priya pastes it again into the prompt of her endpoint-writing helper in Claude Code. The guide already exists as a Skill in the project, and she wants the helper to have it from the first turn. Her helper is a custom subagent, defined by a Markdown file with YAML frontmatter, and the `skills` field is the fit.

Skills named in `skills` are preloaded into the subagent's context at startup. Claude Code injects the full skill content, not only the description. Adding `Skill` to the `tools` field is not the way to preload; `skills` is the field for that.

The field is also not an allowlist. The subagent can still invoke project, user, and plugin skills that aren't listed, by calling the Skill tool, so Priya lists only the guide it always needs.